**How do I install a plugin for everyone but let people remove it?**

*I'd like our Claude Enterprise plugin on by default without forcing it on anyone. What does the Plugins API call that?*

The value you want is `auto_install`. It is one of four values for installation settings, which control who can use an organization-owned plugin:

| Value | Effect for members |
| --- | --- |
| `required` | Installed, with no option to remove it |
| `auto_install` | Installed, but removable |
| `available` | Installable on request |
| `not_available` | Hidden |

These values travel in fields named `installation_preference`. On the plugin and marketplace objects, you will also see them in `organization_installation_preference` and `default_installation_preference`. A setting is written with `POST /v1/organizations/plugins/{plugin_id}/installation_settings/{target}`, for the whole organization or for one group.